# Where git runs: SSL variables under Anthropic-managed git

A runner in a Claude Code self-hosted environment (public beta on Team and Enterprise plans) invokes git in several places: its own clone and fetches, the session, and lifecycle hooks. With Anthropic-managed git, some of those connections carry a session's token to Anthropic. A runner on Claude Code v2.1.283 or later therefore doesn't pass `GIT_SSL_CAINFO` or `GIT_SSL_NO_VERIFY` along uniformly. The rules below hold when either variable is set in the environment of a runner whose sessions use Anthropic-managed git.

**`GIT_SSL_CAINFO`** names a PEM file of your CAs. The runner's own clone and fetches drop the variable and verify Anthropic-managed git against a per-session certificate file, assembled from the host's system CA bundle plus your certificates. Git in the session receives `http.sslCAInfo` configuration pointing at your file instead of the variable, along with `http.<url>.sslCAInfo` entries that send Anthropic-managed git checks to the per-session file. The `checkout` and `post-session` hooks see the variable exactly as you set it.

**`GIT_SSL_NO_VERIFY`** turns certificate checks off, though not everywhere. The runner's own clone and fetches run without it and verify what they are presented. Session git gets `http.sslVerify=false` as a substitute, which leaves checks off for other hosts, while `http.<url>.sslVerify=true` entries keep them on for Anthropic-managed git. The `checkout` and `post-session` hooks get that same pair of settings when the session has a repository on Anthropic-managed git.

A `command` hook starts with the session's environment, so for both variables it matches session git.

The runner reports its handling for every session that uses Anthropic-managed git. Look for a `[runner:warn]` line starting with `governed git: GIT_SSL_CAINFO is set` or `governed git: GIT_SSL_NO_VERIFY is set`. It covers the runner's git, session git and hooks, and closes by saying whether a change is needed.